**How a Claude Code plugin agent describes its own triggers**

Anthropic's anthropics/claude-plugins-official repository on GitHub contains the plugin-dev plugin, a toolkit for developing Claude Code plugins. One of its skills, agent-development, includes a reference file named triggering-examples.md, titled "Agent Triggering: Best Practices". The guide explains how to write trigger descriptions that cause an agent to be dispatched reliably.

According to the guide, an agent file talks about triggering in two places, and the two are loaded at different times. The first is the `description:` field in the file's YAML frontmatter. It enters context whenever the agent is registered, and the harness uses it to decide when to dispatch the agent. The second is a "When to invoke" section in the agent body. That text is loaded only when the agent is actually invoked, and it holds worked scenarios as a bullet list of prose descriptions.

Three rules govern the `description:` field. It is a single line of flat prose within the YAML scalar. It names 2-4 trigger scenarios, each written as a noun phrase. It ends by pointing to the body's "When to invoke" section.

The body section follows this pattern:

```markdown
## When to invoke

[Two to four representative scenarios as prose bullets. Each describes the situation
in third person and what the agent should do.]

- **[Short scenario name].** [What the situation looks like — what just happened or what
  the user is asking for — and what the agent should do in response.]
- **[Short scenario name].** [Same.]
```

Every bullet has a bold name followed by a third-person account with two parts: the situation, meaning what just happened or what the user is asking for, and the response expected of the agent. The frontmatter therefore lists the triggers briefly and sends the reader to the body, where each scenario is worked through.